The `capacity-plan` skill in Anthropic's Operations plugin sets utilization targets by role type, where utilization is the share of a person's capacity that is allocated to work. For individual contributors (ICs) and specialists, the target is 75-80%. The skill's stated reason is to "Leave room for reactive work and growth" rather than filling every available hour.